Anthropic's June 3, 2026 article "How Anthropic enables self-service data analytics with Claude" reported how much of the company's own analytics work Claude handled. At the time of publication, 95% of Anthropic's business analytics queries were automated via Claude, with approximately 95% accuracy in aggregate. The authors described this work as often rote and repetitive, and said that giving it to Claude let the data science team concentrate on more strategic work like causal modeling, forecasting and machine learning.